All the tests for a credit union's rewritten interest calculator pass, and Marguerite has a nagging doubt: would they notice if the rounding were wrong? The build notes contain a line saying someone already checked that.

The code-modernization plugin's `modernize-verify` command for Claude Code runs its own canary, a deliberate break meant to show whether the tests catch it. Claude copies the module, along with what it builds from (such as a parent POM), into a scratch folder outside `modernized/` and `analysis/`. There it breaks one line that matters, for instance a rounding mode, a threshold by one or a comparison, and runs the tests that cover it, at least their class or file. The XML or raw log is kept in `analysis/$system/equivalence/canary/<module>/`, and the verdict script compares its failures with the clean run's. A `Canary:` line in the notes is only a claim and is not counted.